**Q: How much text per box does Anthropic's pitch-deck skill allow?**

A content box holds at most 6-7 bullets, and each bullet runs to at most 2 lines. Those limits come from the text density rules of the pitch-deck skill in Anthropic's financial-services repository, which fills investment banking PowerPoint templates with data from source files. Two more rules accompany them. Parenthetical examples go either on the same line as the point they illustrate or indented below it. Orphan words, meaning a single word left alone on a new line, are not allowed.